**Opus 4.6 vs. Sonnet 4.5 on finance tasks: how big a gap?**

Over 23 percentage points, by Anthropic's measurement. On February 5, 2026, Anthropic reported that Claude Opus 4.6 improved by that margin on Claude Sonnet 4.5, which had been its state-of-the-art model just a few months earlier. The figure comes from Real-World Finance, Anthropic's internal evaluation of about 50 investment and financial analysis use cases involving spreadsheets, slide decks, and word documents. It is a result that Anthropic reported on its own test, not on an external benchmark.